**Q: I'm designing an AI app that will hook up to a bunch of MCP servers. Some have tools, some only have data. How does a host normally keep track of who offers what?**

The application's MCP client manager handles it. It connects to the configured Model Context Protocol (MCP) servers and stores each server's discovered capabilities for later use. In protocol version `2026-07-28`, a server reports those capabilities in the `capabilities` object of its `server/discover` response.

The application consults the stored information to determine which servers can provide tools, resources or prompts, and whether they support real-time updates. A server that advertises `"tools": {"listChanged": true}` and `"resources": {}`, for example, offers tools and resources and can send notifications about tool list changes to clients that subscribe.